**Choosing what to roll back in Claude Code**

Files and messages can be rolled back together or separately in Claude Code. Run `/rewind` and pick one of the session's prompts. To undo file changes while holding on to the discussion, choose **Restore code**. To go back in the discussion while your code stays as it is now, choose **Restore conversation**. For both at once, use **Restore code and conversation**. Backing out without any change is **Never mind**. When the two code options are missing, the checkpoint (restore point) you picked has no tracked file changes to revert.